**Choosing between Claude Design and Claude Slides**

A team that wants a prototype, an interactive microsite, or a design matching its brand, all built through a conversation with Claude, should use Claude Design. Someone who wants a presentation should reach for a different tool. Slide decks now belong to Claude Slides, a dedicated presentation tool, while designs, prototypes, and microsites remain the work of Claude Design.